**Webhooks: three triggers to alert on**

Webhooks are the means of monitoring sessions in Claude Managed Agents (beta), and an alert is recommended for three events. The first is a session going idle, the second is a session reaching its budget (its spending cap), and the third is a session terminating. The idle event carries an extra step: after the alert, check why the session went idle.